Cache-breaking changes, here an effort switch and an added tool, affected cost according to their timing but left accuracy roughly level in Anthropic's August 2026 triage-agent test on Claude Sonnet 5. The arm with no changes, the arm that changed mid-session, and the arm that changed on the first request after compaction (the summary of a long conversation) each averaged 14.2 of 20 labels. The arm that changed on the request triggering compaction averaged 14.7.